**Managing resources and security in an MCP client**

A Model Context Protocol (MCP) client holds a live connection to a server and a secret key for the Anthropic API, and both need care. The connection should last while the server is in use, the client should cope with the server disconnecting, and closing must happen every time. In TypeScript, putting the close call in a `finally` block achieves that. On the security side, responses from the server should be validated and tool permissions treated with caution. API keys such as `ANTHROPIC_API_KEY` are stored securely in a `.env` file.